**Show the Claude for Government Web import banner** is a setting under Appearance on the Claude for Government **Config** page. It shows a banner on Claude Desktop's home screen inviting members to import their conversations and projects from Claude for Government Web. The default is Off, and it applies to Claude Desktop 2.9939.2 or later. Members see the banner only in organizations where Anthropic has enabled the import.